Getting an ID for a local text file, so that Claude can be pointed at it later, is the job of a Files API upload. In PHP, the open handle from `fopen('upload_me.txt', 'r')` is wrapped by the class `Anthropic\Core\FileParam` and labeled `text/plain`. That wrapped value is passed as the `file:` argument of `$client->files->upload()`, and the ID comes back as `$file->id`. This works in Anthropic PHP SDK 0.43.0 and up, where the Files API needs no beta header.

```php
use Anthropic\Core\FileParam;

$file = $client->files->upload(
    file: FileParam::fromResource(fopen('upload_me.txt', 'r'), contentType: 'text/plain'),
);
$fileId = $file->id;
```